The finance systems manager at an insurance broker, Adaeze, wants to know whether staff use a connector more from spreadsheets or from email. She grouped her analytics query by product and got one row marked `office_agent`, which seems to lump all Office apps together.

The detail is already inside that row. In Get Connector Usage (`GET /v1/organizations/analytics/connectors`, Claude Enterprise plan, `read:analytics` scope), an `office_agent` row carries its per-surface breakdown in `office_metrics`:

```json
"office_metrics": {
  "excel": { "distinct_session_connector_used_count": 0 },
  "outlook": { "distinct_session_connector_used_count": 0 },
  "powerpoint": { "distinct_session_connector_used_count": 0 },
  "word": { "distinct_session_connector_used_count": 0 }
}
```

Each entry counts distinct Office Agent sessions that used the connector within that Office product. Adaeze compares `excel` with `outlook` to get her answer. The counts are approximate in date-range mode (typical error under 2%) and null on aggregated rows where a distinct count cannot be computed.